Tracing a family line can take Claude many searches and page fetches in a row. A genealogy service finds that its live calls often come back paused before the report is written, although customers happily wait a day.

The Message Batches API suits this work. It processes Messages requests asynchronously, and its worker runs the same server-side agentic loop, the cycle that drives server tools such as web search and web fetch, as the synchronous Messages API. The difference is that a batch request has no open connection to maintain. Its loop can therefore run more iterations in a turn than a synchronous request before returning `stop_reason: "pause_turn"`.

Pauses remain possible in a batch. The service should still check each result's `stop_reason`, since `pause_turn` means that the turn did not complete and needs a follow-up request.